**Look at what the agent reads, then at what it can do**

Does the agent read emails, tickets or uploads while also running shell commands that use a credential? On Claude Managed Agents (beta), the remedy is a single-purpose custom tool in place of `bash`, or per-call approval through `always_ask` if `bash` has to remain. Does the agent read webpages or search results while also being able to change records or write files? Then either disable the web tools, `web_fetch` and `web_search`, or allow them only sites you run or trust. Both cases pair text that outsiders can write with a tool that can act on it.